**Found my build in the version list. Upload again to be safe?**

*Create a version never returned a response, but the plugin's list in the Claude Platform Plugins API shows a newer version with my key's `api_key_id` and this build's `release_notes`. I'd feel better with a clean success response.*

Skip the second upload and continue with the version you found. It is newer than the `latest_version_id` you recorded and it is yours, which is the evidence that the first attempt was stored. Another upload can store the same files twice, because no Plugins API endpoint accepts an `Idempotency-Key`, and you cannot delete a single version afterward. The exception is when members cannot use the plugin's skills. Then follow the troubleshooting steps for `registration_pending`, which can involve a new upload.